A platform engineer named Hana keeps two nearly identical copies of a risk question: a light one for most of the repository and a careful one for billing code. The copies keep drifting apart. In Claude Approvals (public beta for Team and Enterprise plans), one custom classifier with an input replaces both. A classifier is a question that a Claude model answers about a pull request, and an input is a value that a rule can set for a run.

Hana defines the input under `inputs` in `def.yml`, giving it a `default` and either `values` or `min` and `max`:

```yaml
inputs:
  rigor: { values: [quick, thorough], merge: right, default: quick }
```

The billing rule sets it in parentheses after the classifier's name, as in `"repo/change_risk(rigor=thorough) = low"`. Her prompt should say what `quick` and `thorough` each change.